**Glossary: five Claude Platform terms introduced in April and May 2026**

**Claude API skill.** An open-source Agent Skill, released on April 29, 2026, that supplies Claude with current reference material for building on the Messages API and Claude Managed Agents in eight languages. It shipped bundled with Claude Code and was published at github.com/anthropics/skills in the `skills/claude-api` folder.

**Dream.** An operation in Claude Managed Agents, Anthropic's managed harness for autonomous agents. Its inputs are an existing memory store and transcripts of past sessions. Its result is a reorganized output memory store in which duplicate entries are merged, stale ones are replaced and new insights are surfaced. Dreams became available on May 6, 2026 as a research preview: access was by request, and the endpoints sat behind the `dreaming-2026-04-21` beta header.

**Memory (Claude Managed Agents).** The agent memory feature, which entered beta on April 23, 2026. It used the standard `managed-agents-2026-04-01` beta header, unlike Dreams, which had a header of their own.

**Rate Limits API.** An interface released on April 24, 2026 for administrators. It lets code query the rate limits configured for an organization and for its workspaces.

**Workload Identity Federation.** A way to authenticate a workload to the Claude API without a long-lived static API key, launched on May 4, 2026. The workload presents a short-lived OIDC token from the developer's own identity provider. Supported providers included AWS IAM, Google Cloud, GitHub Actions, Kubernetes, Microsoft Entra ID, Okta and SPIFFE, among others. Issuers and federation rules are set up in the Claude Console, while the SDK exchanges and refreshes tokens automatically.